A platform engineer notices that Claude sometimes addresses a note to plain `docs`, and other times the address includes a short extra code. He wonders whether something is misconfigured.

Both forms are normal in Claude Code cross-session messaging, the feature that lets Claude send text between your sessions (v2.1.224 or later on macOS and Linux, including WSL 2; v2.1.234 or later on native Windows). The form depends on how many live sessions answer to the name. If exactly one does, Claude Code delivers the message using the name alone. If several sessions share it, or Claude Code was unable to check everywhere his sessions run, Claude adds a short identifier to each row of its session listing and puts that identifier in the address.